# Four misconceptions about editing a Claude conversation's history

These corrections concern the Claude API on models with preserved thinking, for example Claude Mythos 5.2, Claude Opus 5.6, and Claude Sonnet 5.6. Thinking from earlier turns can become invalid when something before it changes. The request then fails the prefix check and can get a 400 error.

**"A thinking block with no text is junk and can be stripped."** It is a finished block. The reasoning is stored, encrypted, in its `signature`. Return the entire `content` array of every response, in order, and check serializers, filters, and stream parsers, which can break this. Turns containing a `fallback` block have their own rule.

**"Polishing a tool description is harmless."** One reworded sentence invalidates the thinking already in the conversation, because `tools` precedes all of it. Adding or removing an entry does the same, unless the tool is a deferred one. Send the same `tools` each time.

**"An outdated system message can be cleaned up."** On models that accept system messages, a `role: "system"` message delivers an instruction in the middle of a conversation. Once sent, it stays for the rest of that conversation. Deleting it or changing its wording invalidates the thinking that follows. When the situation changes, append another message, and send none while nothing has changed:

```json
{ "role": "system", "content": "Plan mode is off. You can edit files." }
```

**"Telling Claude it is read-only makes it read-only."** A system message is no guarantee that Claude follows the instruction. A limit such as read-only mode belongs in the code that runs the tools, where a write call can be rejected regardless of what the model requests.